A school district's agent spends hours rebuilding bus routes on Claude Fable 5.2. The transport coordinator reads its closing message between phone calls and can't tell which files or routes it means.

People who read a final report after long agentic work usually haven't seen the tool calls or files behind it. For final reports and handoffs from Claude Fable 5.2, Anthropic provides system prompt text that describes this reader to the model. It opens:

```text
# Communicating clearly
Write for an intelligent but low-context reader. The person reading has not seen your tool calls, your reasoning or the files you opened, and may be switching in from other work. Messages should generally be self-contained: the reader should understand what you mean without having to dig for other context.
```

The developer adds the text to the system prompt and adjusts it to the coordinator and the product.